A lab technician has bundled a Python cleanup script alongside her written instructions and is assembling a first trial request. She wants to know what else belongs in the call besides the reference to her upload. Her bundle is a custom skill, a directory of instructions with optional scripts. The `test_skill` helper in the Claude Cookbook custom Skills tutorial (published October 15, 2025), written for the Anthropic Python SDK, sends the skill and the code execution tool together in one `client.beta.messages.create` request:

```python
response = client.beta.messages.create(
    model=model,
    max_tokens=4096,
    container={"skills": [{"type": "custom", "skill_id": skill_id, "version": "latest"}]},
    tools=[{"type": "code_execution_20250825", "name": "code_execution"}],
    messages=[{"role": "user", "content": test_prompt}],
    betas=["code-execution-2025-08-25", "files-api-2025-04-14", "skills-2025-10-02"],
)
```

The skill goes in `container`. The tool goes in `tools`, with type `code_execution_20250825` and name `code_execution`.